**What happens first when a new self-hosted Claude Managed Agents release starts?**

*Does the server come up and then update the schema, or the reverse? I want to know what could hold things up on our Kubernetes cluster.*

The migration, meaning the change to the database schema, runs first. The new release starts your server after that.

On Kubernetes, inspect `pg_stat_activity` in your database before you upgrade the server chart. You're checking that it lists no long-running query and no long-running transaction, because either can block the migration. Continue once the view shows neither.

The migration can't be undone, so have a good database backup before this point. Patch releases are the exception: when only the third number of the version changes, there is no migration.